**Q: I'm leading a session on AI fluency next week and don't have time for a full course. Anything short for facilitators?**

Claude Academy offers three short tutorials for teaching and facilitating, all in the AI Fluency collection:

- "Getting good at Claude: A research-backed curriculum" takes 6 minutes.
- "Anthropic Education Report: The AI Fluency Index" takes 10 minutes.
- "A discussion guide for the AI Fluency Index" also takes 10 minutes.

Together they add up to 26 minutes. Two of them concern the AI Fluency Index, one presenting the report and the other providing a guide for discussing it, so they fit together if your session centers on that report.